**Measuring reasoning loss: the conversation as the unit**

Claude Sonnet 5.5+, Opus 5.5+, Claude Haiku 5.5 and the 5.1 and 5.2 versions of Claude Fable and Claude Mythos use preserved thinking. The Claude API binds each `thinking` block to the conversation that produced it, and an edit to an earlier turn invalidates every block after the edit. A conversation in which this happens has a *break*.

A baseline for a harness comes from replaying a slice of captured conversations and recording three quantities. The first is the share of conversations with a break. The second is the distribution of the turn at which the first break occurs. The third is coverage: how much of the slice replayed thinking at all. Once the causes are identified, they are ranked by how many turns of reasoning each one costs.

Coverage decides how to read a clean result. When the slice replayed thinking on most turns and no block was dropped, the harness needs no changes, and saying so is a successful outcome.

When breaks do appear, each cause gets a change of its own. Break share and first-break turn are recorded before and after that change, so the effect belongs to a single fix. Some fixes affect behavior, and those need an eval to confirm that quality held; safety fixes are the exception.

Per-conversation thinking carries into monitoring. An invalidated block fails on every subsequent request that sends it back, so the number of `prefix_binding_mismatch` entries grows with conversation length. A production alert should fire on the first such entry in each conversation and ignore the running total.